Session transcript endpoints in the Compliance API expose conversations from Claude apps and agents to compliance reviewers, and only Claude Enterprise organizations can call them. Each transcript covers a single conversation with Claude: the user's prompts, the assistant's responses, and the tool calls with their results, in sequence. The endpoints support eDiscovery (electronic discovery) exports and data loss prevention (DLP) enforcement. Coverage of some products is in beta.